A logistics company runs a second Slack workspace for its warehouse staff. Tomás, an Owner in the company's Claude organization, wants Claude available there too, but in that Slack workspace he is only a regular member.

What he needs is another Claude Tag workspace pairing, the link between a Slack workspace and a Claude organization that lets `@Claude` run in that workspace. Adding one after the initial setup has two role requirements. He must be an Owner in his Claude organization, which he is. He must also be a Workspace Admin, or a Grid Org Admin, in the Slack workspace he is adding, which he isn't yet. Once Tomás holds the Slack role as well, he can open **Claude's access > Channels > Slack** and click **Connect new** under **Connected workspaces**.